`inference_geo` is a field in the Managed Agents (beta) model config object that pins the geography serving the agent's model requests. It accepts `"us"` or `"global"` and sits beside `id` in the `model` value given at agent create. The field is also applied when it appears in a per-session `model` override.

```
{id: "claude-opus-5-6", inference_geo: "us"}
```